Half-remembering a type name is common in the Anthropic Java SDK for the Claude API: a developer knows it has something to do with web search, for example, but lacks the exact spelling. A case-insensitive search through the core jar's listing turns up candidate names quickly. Once the class is known, a second lookup reveals its members, which helps with an unknown builder method. The first lookup is `jar tf` piped into `grep -i`, and the second is `javap` with `-classpath`.

```bash
jar tf <anthropic-java-core jar> | grep -i websearch
javap -classpath <jar> com.anthropic.models.messages.WebSearchTool20260318
```